A toy maker generates an internal FAQ from the questions employees put to Claude in Slack. The script drops every message that has a `delivery` object, the field describing how a message from another bot or Claude session arrived, and treats the rest as staff questions. The draft FAQ contains automated ticket notices and some polished answers.

This matches how Compliance API remote session transcripts (Claude Enterprise) work. A `user` message with no `delivery` object may still not be a person's writing. Posts that an app makes through a person's Slack account can appear as `user` messages, and so can Claude's answers from that person's own session.

Filtering on `delivery` removes many non-human messages but does not establish authorship for the remainder. The FAQ script should treat what is left as candidates and have an editor confirm them before publishing.